**Does the last-resort handler see a dropped stream?**

A final catch clause around a Claude API call is meant to collect error responses, error events sent inside a stream, client timeouts and failed connections. Whether it also collects a connection lost in mid-stream depends on the SDK. Java code gets all of these cases from `AnthropicException`, and Ruby code gets them from `APIError`. PHP code needs separate handling for the mid-stream drop, since `APIException` covers everything listed except that case.

```ruby
begin
  # Claude API call or stream
rescue Anthropic::Errors::APIError => e
  # includes a dropped stream
end
```